"Do I have to set up a test platform for this?" asks the author of a sailing-forecast app, where Claude turns raw wind and tide data into a short briefing. She has sample forecasts and a way to score briefings, but nothing that pushes each sample through the app.

The missing piece is the runner, the part of an eval that executes the app against each input so the output can be graded. For a Claude app it is usually a plain Python script, and in her case a loop that passes each forecast to the briefing function is enough. Other forms also work: a CLI, a pytest suite, or whatever suits the project's stack. The choice of form matters far less than whether she agrees that the inputs are the cases she cares about and that the grades measure the right thing.